**Breaking skill usage out per member, group or product**

Skill usage can be split per member, per RBAC (role-based access control) group or per product surface instead of being reported for the organization overall. Each resulting row gains fields holding the values it was split by, and further pages are reached with `next_page` as usual. Claude Enterprise organizations request this from the Claude API's `GET /v1/organizations/analytics/skills`, with a `read:analytics` key, by setting `group_by[]` to `user_id`, `rbac_group_id` or `product`. Other dimensions cause a 400, and the list is limited to 100 entries.

```http
GET /v1/organizations/analytics/skills?date=2026-03-02&group_by[]=product
```